The Common Room plugin's manager-report skill describes who can query what. Managers are limited to the teams they manage and those teams' sub-teams, and any other request is denied; Claude is told to say so plainly when a request fails that way. Admins and owners can query any team. For a whole-workspace report, the skill lists Personas (the team objects) with no filter and limit 1000, then passes every id that has a null `parentId`.